**invoice-chase: the two Airwallex connectors**

The invoice-chase skill in Anthropic's small-business plugin distinguishes two Airwallex connectors. The one named airwallex reaches the production account at `mcp.airwallex.com/mcp`, while airwallex-developer provides a sandbox plus docs. The plugin declares the production connector, which is the one the owner wants. If the owner connected the developer connector by mistake, every figure is sandbox data, and the skill tells Claude to say so and stop.